Three months is the dividing line between two styles of customer reply. Past it, the customer is established: the writing turns warm, collaborative and more direct, may mention earlier conversations and shared history, and reflects the customer's goals. During months 0-3 the customer is new, so the writing is more formal, explains more, assumes no prior knowledge and volunteers help and resources. Anthropic's customer-support plugin sets this distinction in its `/draft-response` skill, which drafts customer-facing messages.